Each evening a marina wants an agent to reconcile berth bookings, and the developer has three things to put somewhere: the timetable, the sandbox that another agent already uses, and the opening instruction. In Claude Managed Agents, all three go into one deployment file, `deployments/berths.md`, synced with `ant apply`.

The file names the agent and the environment by path. A reused environment is the exception: it is named by its existing `env_...` ID in `environment_id`. The frontmatter holds `schedule`, `async_tools` and the rest of the deployment's create body. Whatever he writes in the Markdown body becomes the kickoff, sent as a `user.message`.

An Outcome kickoff is written differently. In that case `initial_events` goes in the frontmatter and the Markdown body stays empty. He picks one form, because a file should never carry both.